**Can I quote a thinking summary as what Claude said?**

*Our dashboard shows Claude Opus 5.6 agent runs. I turned on summaries via the `display` field of `thinking`. I'd like to list all summaries at the top and also parse them to drive some app logic. Any objection?*

Two objections. First, keep the sequence: walk the response content in order, rendering every `text` block and every `thinking` block that isn't empty. Empty `thinking` blocks have nothing to show, so the interface skips them, though they still go back unchanged when you return tool results.

Second, the summaries are not the model's original wording. That holds for both `display` values, `"summarized"` and the beta `"updates"`. Use them for display and nothing else, which rules out parsing them for logic or presenting them as verbatim quotes.